# Pull Request Review: A Per-Customer Report Handler Using Three Agent Skills

The change under review adds a Python SDK handler to a multitenant product. It combines two Anthropic pre-built Agent Skills with a custom Skill that one customer uploaded. The author notes that all customers' Skills currently live in the Default Workspace.

```python
client = anthropic.Anthropic()

response = client.messages.create(
    model="claude-opus-5-6",
    max_tokens=4096,
    container={
        "skills": [
            {"type": "anthropic", "skill_id": "xlsx", "version": "latest"},
            {"type": "anthropic", "skill_id": "pptx", "version": "latest"},
            {"type": "custom", "skill_id": "skill_01AbCdEfGhIjKlMnOpQrStUv", "version": "latest"},
        ]
    },
    messages=[{"role": "user", "content": "Turn last quarter's orders into a slide deck"}],
    tools=[{"type": "code_execution_20250825", "name": "code_execution"}],
)
```

**Approved: the request shape.** One Messages API request can carry several Skills in the `skills` list of `container`, and pre-built and custom entries can be mixed. The code execution tool, which Skills require, is present in `tools`.

**Blocking: the storage location.** The Default Workspace is open to every service account and to every user whose organization role allows API access, in addition to the workspaces they were added to. Skills that must remain separate belong in their own workspace, reached only with keys scoped to it.

**Requested change: one workspace per customer.** The workspace is the isolation boundary for custom Skills. Creating one for each tenant gives that tenant's Skills hard isolation from the rest.

**Question: which platform will run this?** On Claude Platform on AWS and on Claude Models on Google Cloud (Anthropic managed), the cloud provider's identity and access management (IAM) controls workspace access, so please check that access model before counting on workspaces for separation. If the target is AWS, an IAM policy can name a specific workspace in order to grant or deny access to it and to the custom Skills it holds.